**Before shipping application code, I want proof that my EKS pod's token is accepted by Anthropic. What raw HTTP request performs the exchange?**

Run the Workload Identity Federation exchange yourself from inside the pod. POST a JSON body to `https://api.anthropic.com/v1/oauth/token`. Set `grant_type` to `urn:ietf:params:oauth:grant-type:jwt-bearer` and put the contents of the projected token file in `assertion`. Four IDs complete the body: `federation_rule_id`, `organization_id`, `service_account_id` and `workspace_id`. This cURL version assumes the Pod spec sets the matching environment variables:

```bash
JWT=$(cat "$ANTHROPIC_IDENTITY_TOKEN_FILE")

curl -sS https://api.anthropic.com/v1/oauth/token \
  -H "content-type: application/json" \
  -d @- <<JSON
{
  "grant_type": "urn:ietf:params:oauth:grant-type:jwt-bearer",
  "assertion": "$JWT",
  "federation_rule_id": "$ANTHROPIC_FEDERATION_RULE_ID",
  "organization_id": "$ANTHROPIC_ORGANIZATION_ID",
  "service_account_id": "$ANTHROPIC_SERVICE_ACCOUNT_ID",
  "workspace_id": "$ANTHROPIC_WORKSPACE_ID"
}
JSON
```

An `access_token` beginning with `sk-ant-oat01-` in the response means that the exchange worked.